The deployment pipeline for a pharmacy inventory assistant on Azure Kubernetes Service (AKS) just went green, but nobody has proven that a pod can reach Claude with its Azure identity. The setup uses Workload Identity Federation: the pod obtains a Microsoft Entra token and trades it at `POST /v1/oauth/token` for a short-lived Anthropic access token.

Run the test from inside a pod labeled for Entra Workload Identity. Success is a `200` response with an `access_token` that begins with `sk-ant-oat01-` and an `expires_in` value counted in seconds. The Python SDK performs that exchange when given a token provider. Here `<APP_ID>` is the client ID of the app registration that represents the Claude API audience:

```python
import os
from pathlib import Path

import anthropic
import requests
from anthropic import WorkloadIdentityCredentials


def fetch_entra_token_via_federation() -> str:
    federated_token = Path(os.environ["AZURE_FEDERATED_TOKEN_FILE"]).read_text()
    response = requests.post(
        f"https://login.microsoftonline.com/{os.environ['AZURE_TENANT_ID']}/oauth2/v2.0/token",
        data={
            "client_id": os.environ["AZURE_CLIENT_ID"],
            "grant_type": "client_credentials",
            "scope": "api://<APP_ID>/.default",
            "client_assertion_type": "urn:ietf:params:oauth:client-assertion-type:jwt-bearer",
            "client_assertion": federated_token,
        },
        timeout=5,
    )
    response.raise_for_status()
    return response.json()["access_token"]


client = anthropic.Anthropic(
    credentials=WorkloadIdentityCredentials(
        identity_token_provider=fetch_entra_token_via_federation,
        federation_rule_id=os.environ["ANTHROPIC_FEDERATION_RULE_ID"],
        organization_id=os.environ["ANTHROPIC_ORGANIZATION_ID"],
        service_account_id=os.environ["ANTHROPIC_SERVICE_ACCOUNT_ID"],
        workspace_id=os.environ.get("ANTHROPIC_WORKSPACE_ID"),
    ),
)

message = client.messages.create(
    model="claude-opus-5-6",
    max_tokens=1024,
    messages=[{"role": "user", "content": "Hello from Azure"}],
)
print(next(block.text for block in message.content if block.type == "text"))
```